Weekly, monthly, and quarterly are the three intervals at which an organization might examine the results of an AI pilot. Dashboards each week accompany regular stakeholder reviews, business reviews follow each month, and executives receive a briefing each quarter. Together these make up the pilot review cadence that Anthropic, in its Enterprise AI Transformation Guide, puts forward as something for organizations to consider setting up.